Before each send, a subtitle studio's app shows editors how large the next request will be. The figure comes from measuring the text that the app itself wrote, and it reads low whenever a slow transcription job is involved.

Token counting on the Claude API is the better source for that figure. It supports async tools, where a slow call is answered with `status: "running"` and finished by a late result, and it follows the same rules as a Messages request.

The count covers things that a home-made measure can miss:

- the wait tool declared in `tools`
- the short text that the API adds to running and late results, including one or two tokens for each line of a late result's output
- any call that Claude still receives after a compaction summary